Live visibility into a working agent comes from streaming its session's events. An application that attaches halfway through a Claude Managed Agents session (beta) sees what happens from that moment on, and the earlier events never arrive over that connection. Python code gets this real-time feed from the context manager `client.beta.sessions.events.stream(session.id)`, where `session.id` identifies the session to follow and `client` is the SDK client:

```python
with client.beta.sessions.events.stream(session.id) as stream:
    for event in stream:
        if event.type == "agent.message":
            print("The agent replied")
```